**The plan for the first `hillclimb` search on tau2-bench retail**

The plan that `hillclimb`, the Claude API skill's configuration search, presented for Anthropic's first tau2-bench retail search left five things unchanged: user simulator, grader, caching, temperature and tasks. Only effort, model and prompt varied. tau2-bench retail is a conversational-agent benchmark of 114 tasks. The final one of the four questions asked before approval began by sizing a single pass:

```
One pass over the full set is 114 cases x 1 rep on claude-opus-5, roughly 22 minutes.
```